**Design note: a multi-turn Claude assistant on Vertex AI**

This note plans a chat assistant that calls Claude models through Vertex AI. Its three decisions follow reference answers in the evaluation set of the Claude Cookbook guide "Retrieval augmented generation", published July 2, 2024, and reflect the guidance of that date.

*Access.* A developer authenticates with GCP first and only then accesses Claude models on Vertex AI. The command for this step is:

```bash
gcloud auth application-default login
```

*Conversation state.* Claude's API is stateless, which means that a request carries no memory of the requests before it. The application therefore owns the conversation. It keeps a history array, appends each new message to that array, and sends the full array every time it calls the API. On a third user turn, for instance, the request contains the two earlier exchanges as well as the new question. Sending only the latest message would drop the context that the earlier turns established.

*Rollout.* One reference answer in the same evaluation set lists seven practices, and this design adopts them as the launch checklist:

1. Implement retry logic for error handling.
2. Run thorough staging and testing.
3. Carry out load testing.
4. Set up error handling and logging.
5. Release through a gradual rollout.
6. Provide documentation and training.
7. Put monitoring and alerting in place.

The checklist applies to the first two decisions as well. Staging tests should include conversations of several turns, to confirm that the whole history is sent, and the team's documentation should record the `gcloud` authentication step for new developers.